Services at a restaurant-reservation platform are split between Java, PHP, and Ruby. The infrastructure lead wants one way to hand an admin token to whichever script ends up connecting the company's Google Cloud bucket, without language-specific plumbing.

An environment variable covers all of them. For customer-owned storage in Enterprise Frontier Safeguards (EFS), a beta feature that stores Sealed Safety Data in the customer's own bucket, the Admin API expects an access token with the `org:admin` scope. The `ant` CLI and the Anthropic SDKs for Python, TypeScript, C#, Go, Java, PHP, Ruby, and Rust all pick it up from `ANTHROPIC_AUTH_TOKEN`:

```bash
export ANTHROPIC_AUTH_TOKEN="your-access-token"
unset ANTHROPIC_API_KEY
```

The second line matters: if `ANTHROPIC_API_KEY` is also present, the key is sent instead. The token's account must have the admin role, and Rust additionally needs the SDK's `admin` feature.